"Confirm Integration Surface" is the first check in the Meeting SDK Web 5-Minute Preflight Runbook of the Zoom plugin for Claude. It asks the developer to verify that the integration is a Meeting SDK embed path for Web, and not one built only on a REST `join_url`. The same check notes that wrapper platforms, listed as Web, React Native and Electron, require extra runtime and bridge checks.